**Q: An activity event gave me a `claude_chat_id`. Can my Admin API key open the chat itself, or remove it?**

An Admin API key can't, but the Claude Compliance API can. It reads chat content, files, and project attachments, and it deletes chats, files, and projects on demand. All of these operations require a Compliance Access Key that carries the relevant scope.

The Activity Feed, where you found that ID, is supported by both key types, which is why your Admin API key worked there. The content endpoints are stricter, and they serve Claude Enterprise data only: the chats, files, and projects in claude.ai organizations. Create a Compliance Access Key with the scoped permissions you need, and send it in the `x-api-key` header along with `anthropic-version`.